**First time doing admin work from a terminal. Could someone give me copy-paste steps for an `org:admin` token for the Claude Admin API, plus any gotchas?**

Install the latest version of the `ant` CLI, open a shell that you keep for administration, and run these in order:

```bash
ant profile list
unset ANTHROPIC_API_KEY
ant auth login --profile admin --admin
export ANTHROPIC_AUTH_TOKEN=$(ant auth print-credentials \
  --profile admin --access-token)
```

Note which profile has the asterisk in the first command's output, because that's the one to return to later. Signing in requires the admin role.

The main gotcha is the login step. It makes `admin` the active profile in your other shells too, so any client there that uses the active profile, such as `ant` itself, can run as an admin until you switch back.